**Still pinned to Anthropic.Bedrock 0.4.0 in C#. Is claude-opus-4-7 in there?**

No, you are one release short. The Anthropic C# SDK's Anthropic.Bedrock package added the model claude-opus-4-7 in version 0.5.0, which was released on 2026-04-16, two days after 0.4.0 (2026-04-14). Version 0.5.0 brought two further API additions alongside the model: token budgets and `user_profiles`. None of the three had been added as of 0.4.0, so moving your pin to 0.5.0 or a later version is the step to take whether you want claude-opus-4-7, token budgets or `user_profiles`.